**`cache_control` on a system text block**

The `cache_control` marker, attached to a text block in the `system` parameter, sets an explicit prompt-cache breakpoint on the Claude API. A breakpoint declares where the static prefix ends, so that Claude can reuse the already-processed tokens on later calls. To use it, pass `system` as a list of text blocks and put the marker on the block that closes the static content. With Anthropic's Python SDK, where `STABLE_PREFIX` is the fixed system prompt text:

```python
system=[{"type": "text", "text": STABLE_PREFIX, "cache_control": {"type": "ephemeral"}}]
```

Hits depend on the content above the marker staying byte-identical.